Two developers at a game studio start separate Slack threads with Claude on the same morning. One worries that their work will collide. The other leaves for two days and wonders whether he must start over in a new thread.

Claude Tag runs sessions in ephemeral sandboxes, meaning temporary isolated environments, on the same infrastructure that runs Claude Code on the web. Each Slack thread gets its own sandbox, so the two tasks run apart.

When a thread goes quiet, its sandbox is released. Replying in that thread builds a fresh one, so the returning developer can simply post his follow-up there. The thread and its visible work persist, but files that existed only inside the old sandbox do not. In a self-hosted environment, each session should get its own container to keep sessions separate.